**Q: New admin here. Can I offer a remote MCP connector in Claude Desktop as opt-in, so it isn't active until someone wants it?**

You can, with `defaultState`, which Claude Desktop v4.29.0 (2026-10-27) added to remote entries of `managedMcpServers`, the managed key for the MCP servers that you configure for users. Put `"defaultState": "off"` on the remote entry. The connector then stays out of each person's sessions until that person turns it on under Connectors in the + menu.

Be careful with a connector that people already use. Adding `"off"` to it turns it off for everyone who has not switched it on, so those users lose it from their sessions until they enable it in that menu.